**Two misreadings of the thinking signature on the Claude API**

Developers who replay `thinking` blocks across turns (preserved thinking) learn that every block's `signature` records the model that produced it, together with the conversation record and the thinking block before it. Two wrong conclusions can follow from that fact.

*First misreading: "The signature names the model, so changing `model` must count as editing the conversation."* The producing model is recorded alongside the conversation record and is not part of it. The `model` field of a request sits outside that record. A request that moves from `claude-fable-5` to `claude-fable-5-1` with identical history has edited nothing, and the switch by itself never fails the prefix check, the test that the conversation before a block is unchanged. The recorded model serves a different test, the model check, which asks whether the current model can read blocks from the producing one.

*Second misreading: "Cross-model reading depends on where the models are hosted."* Model switches work the same way on every platform. When one model reads another's thinking blocks, it does so wherever both models are offered, and that includes Amazon Bedrock and Microsoft Foundry. An older list that limits a pair of models to named platforms is out of date. The account rules for preserved thinking are a separate matter and still apply.

The evidence behind the switching rules has a defined scope. They were observed on the Claude API with four models, `claude-opus-5`, `claude-opus-5-5`, `claude-fable-5` and `claude-fable-5-1`, under both values of the prefix check's `prefix_mismatch_behavior` setting, `"error"` and `"drop_block"`.